# Briefing: Running a Session as Host in the Zoom Video SDK for Web

**Scope.** This briefing covers the calls that a host's interface might use during a session, as documented in the Zoom plugin's Video SDK for Web reference (`anthropics/knowledge-work-plugins`). Here `client` is the object from `ZoomVideo.createClient()` and `stream` is the media stream from `client.getMediaStream()`.

**Explicitly host-only actions.** Cloud recording can be started or stopped only by the host (role=1). Removing a participant with `removeUser` is also marked host only.

```javascript
const recordingClient = client.getRecordingClient();
await recordingClient.startCloudRecording();
await recordingClient.stopCloudRecording();

client.on('recording-change', (payload) => {
  console.log('Recording status:', payload.status);
});

await client.removeUser(userId);
```

**Managing participants.** Audio controls live on the stream: `stream.muteAllAudio()` silences all participants, while `stream.muteAudio(userId)` and `stream.unmuteAudio(userId)` act on one of them. Role changes live on the client: `client.makeHost(userId)` transfers the host role, and `client.makeManager(userId)` appoints a co-host.

**Splitting into groups.** The Video SDK calls its breakout mechanism "Subsessions" and uses it instead of native breakout rooms. After `client.getSubsessionClient()`, the sequence is to pass an array of names to `createSubsessions(roomNames)`, fetch the rooms with `getSubsessionList()`, and hand that list to `openSubsessions(rooms)`. While groups are working, `broadcast()` sends a text message to all rooms, and `closeAllSubsessions()` ends them.

**Presenting with sound.** To play system audio along with a shared screen, add the `secondaryAudio` option when starting the share.

```javascript
const shareElement = document.getElementById('share-element');
await stream.startShareScreen(shareElement, { secondaryAudio: true });
```